**Status page looks stale through Claude**

*Outage status page changes every few minutes. Claude API web fetch. Can I skip any caching?*

Yes. The web fetch tool, which retrieves page content server-side, has a fetch cache, and `use_cache: false` makes it bypass that cache. The option is accepted by `web_fetch_20260309` and later versions, `web_fetch_20260318` among them, so check the date in your tool's `type` first.

A status page during an outage is a proper use. The setting is meant for two cases only: the page changes quickly, or the user asks for fresh content. For anything else, such as a reference article that rarely changes, leave it unset.